# Retrospective: two Go services, one target model

Our team ran `/claude-api migrate`, the model migration subcommand of the `claude-api` skill in Claude Code, on two Go services, with Claude Opus 5.5 as the target. One service calls the Claude API directly and the other runs on Amazon Bedrock.

**Beta cleanup.** The direct service carried `fine-grained-tool-streaming-2025-05-14` among its beta headers. The skill removes beta headers that the target model doesn't require, and this is one example, along with `effort-2025-11-24` and `interleaved-thinking-2025-05-14`. The same cleanup switches calls from the beta method back to the standard one. In Go, that is:

```text
client.Beta.Messages.New()  →  client.Messages.New()
```

**Refusals.** Our handler used to read response content immediately. It now checks for `stop_reason: "refusal"` first. Updating fallback code written against earlier preview shapes is part of the same step.

**Retries.** Claude Opus 5.5 is one of the targets that receive fallback setup, meaning code that retries a refused request. The others are Claude Opus 5.6, Claude Opus 5, Claude Fable 5.2, Claude Fable 5.1, Claude Fable 5, Claude Sonnet 5.6 and Claude Sonnet 5.5. The retry uses server-side fallback (typically `fallbacks: "default"`), the SDK middleware or a fallback credit.

**The Bedrock service.** We had expected two matching diffs, which was a wrong assumption. The skill detects cloud platforms. It preserved the `anthropic.` prefix that Bedrock model IDs use, and it skips changes for features that are unavailable on partner-operated platforms.